**`served_version_pinned: true` without an API call**

`served_version_pinned: true` means an organization-owned Claude Enterprise plugin is fixed to a chosen version, and it can appear even though your code never used the Plugins API to choose one. Two other actions set it: an administrator choosing the version in claude.ai, and a member or administrator publishing a version into the plugin, once the publish goes through. A pin made either way is as permanent as one made through the API.